Priya leads a small engineering team whose company runs its software on Google Cloud. She wants one structured path that takes her developers from their first API call to building agents, instead of a pile of scattered bookmarks.

Claude Academy, at academy.claude.com, offers a course that matches this goal: "Claude with Google Cloud's Vertex AI". It has eight topic sections in this order: Accessing Claude with the API, Prompt evaluation, Prompt engineering techniques, Tool use with Claude, Retrieval Augmented Generation, Features of Claude, Model Context Protocol, and Agents and workflows. A Final assessment closes the course. Priya can send her team to the course under Courses on Claude Academy and have them work through the sections in sequence.